**How did Descript test models for its Underlord video editing agent?**

Descript used an internal evaluation framework with three dimensions: "Don't break things," "Do what I asked," and "Do it well." The team ran frontier models through more than 100 test cases taken from real user queries, and the set was weighted toward nuanced and difficult edits. Scoring is done by an LLM-as-judge, meaning a language model grades each test, and the team has calibrated that judge against human reviewers. On this framework, Claude Opus 4.6 outperformed other leading frontier models by 13–23% on intent adherence.